No API token has to be revoked when you rotate a tunnel token with programmatic access, since the MCP tunnel setup component signs in with Workload Identity Federation. On Claude Platform, where MCP tunnels are in research preview, the credential that does need attention on a Docker Compose host is the OIDC JWT from installation, which has since expired. Re-mint it following the federation provider guide for your environment, and export the result ahead of the rotation as `ANTHROPIC_IDENTITY_TOKEN`.